**I'm writing a runbook for Claude API thinking-block failures. Is one entry recommending `prefix_mismatch_behavior` enough?**

One entry would merge two different failures, so write two and tell them apart by the message text.

The prefix check's error says that a block is bound to a different conversation.

The modified-block error is a 400 `invalid_request_error` stating that `thinking` or `redacted_thinking` blocks in the latest assistant message cannot be modified and "must remain as they were in the original response." It can occur when the blocks in the request don't match what the API returned. Setting `prefix_mismatch_behavior` might not clear it. For this entry, tell engineers that with tool use they must resend every `thinking` and `redacted_thinking` block exactly as received.